**Responding to "The import can’t start until a one-time download finishes"**

"The import can’t start until a one-time download finishes", shown by the import wizard in Claude Desktop on third-party (3P), calls for a short wait and a retry. The download in question is the Claude CLI binary, the helper program that runs claude.ai imports. If that download is running, it keeps going after the message appears. If it failed, running the import again retries it. Wait a few minutes, then run the import again.